# Spot the bugs: a Python PAR draft for a confidential client

This draft starts Sign in with Claude (a Beta Service, subject to change) with a pushed authorization request (PAR), in which the back end posts the sign-in values to `auth.claude.com`. The app authenticates with a client assertion, a short-lived JWT from its identity provider. `AUTH` is `https://auth.claude.com`. Find three faults.

```python
code_verifier = secrets.token_urlsafe(64)
state = secrets.token_urlsafe(32)
nonce = secrets.token_urlsafe(32)

body = {
    "response_type": "code",
    "client_id": CLIENT_ID,
    "redirect_uri": REDIRECT_URI,
    "scope": "openid email",
    "state": state,
    "nonce": nonce,
    "code_challenge": code_verifier,
    "code_challenge_method": "S256",
}
response = httpx.post(f"{AUTH}/v1/oauth/par", json=body)
response.raise_for_status()
par = response.json()
redirect_to = f"{AUTH}/oauth/authorize?{urlencode(body)}"
```

**Fault 1: the verifier is sent as the challenge.** The three random values are generated correctly. Under PKCE with S256, though, the back end keeps the verifier and pushes a challenge derived from it with authlib:

```python
from authlib.oauth2.rfc7636 import create_s256_code_challenge

body["code_challenge"] = create_s256_code_challenge(code_verifier)
```

**Fault 2: the client does not authenticate.** Eight fields are the full body only for a public client. This app needs two more, where `JWT_BEARER` is the assertion type constant and `client_assertion()` returns the JWT:

```python
body["client_assertion_type"] = JWT_BEARER
body["client_assertion"] = client_assertion()
```

**Fault 3: the whole body goes into the browser's URL.** That undoes the reason for pushing. The redirect needs only two parameters:

```python
query = urlencode({"client_id": CLIENT_ID, "request_uri": par["request_uri"]})
redirect_to = f"{AUTH}/oauth/authorize?{query}"
```

The back end then responds to the click with a 302 to `redirect_to`.